`toolRunner` is a method on `client.beta.sessions.events` in Anthropic's TypeScript SDK, within the beta API for Claude Managed Agents. Given a session ID and a list of tool implementations, it executes the custom tool calls that are allowed, returns each result to the session and reconnects on its own.

```typescript
// runTests is a tool built with betaZodTool
const runner = client.beta.sessions.events.toolRunner(session.id, { tools: [runTests], maxIdleMs: 0 });
```

Install the newest `@anthropic-ai/sdk` release before relying on it. Older versions of the runner can execute a call even though it was denied.